`max_list_cost` holds the `amount` and `currency` inside the `budget` object that a Claude Managed Agents scheduled deployment (beta) accepts, the same object a session takes. `amount` is a string in cents, so `"500"` means $5, and `USD` is the only currency. Each time the deployment fires, the cap is copied onto the new session, which from then on behaves exactly like any other budgeted session.

```json
"budget": {
  "type": "limit",
  "max_list_cost": { "amount": "500", "currency": "USD" }
}
```